An index error wakes the on-call developer of a landscaping-proposal service. The failing line reads the first item of Claude's `content` list, and the list has no items, although the request had been running for a long time.

The service uses Resumable Messages, a beta feature (header `resumption-2026-10-08`). When such a response stops at `max_tokens` or at the server timeout, `content` holds complete blocks and nothing else. If the stop arrives before any block has finished, `content` is empty. A proposal written as one long text block produces exactly this result.

Looping over the list handles both cases. In Python, on the parsed JSON:

```python
for block in response["content"]:
    finished_blocks.append(block)
```

The unfinished text is shown separately in `incomplete_content`, and `stop_details.resumption` says whether the turn can resume.